Screening what members upload to claude.ai, early enough that a rejected file is neither stored by Anthropic nor seen by Claude, requires the organization's AI security server to be consulted during the upload. Claude Enterprise organizations get this through file checks, an Inference hooks feature in beta. Only some uploads are covered, and deliberate circumvention by a member is possible. Eligibility has exceptions too, with organizations on a HIPAA-ready Enterprise plan among those that are left out.